**Package names for PDF-to-text, by language**

*PHP app, TypeScript frontend tooling. Which packages does Anthropic's legal summarization example use to get text out of PDFs?*

For PHP it uses `smalot/pdfparser`, and for TypeScript `pdf-parse`. Anthropic's legal summarization guide extracts a PDF's contents as text before asking Claude for a summary, and it picks one library for each language. The remaining six are:

- C#: `PdfPig`
- Go: `github.com/ledongthuc/pdf`
- Java: `org.apache.pdfbox:pdfbox`
- Python: `pypdf`
- Ruby: `pdf-reader`
- Rust: `pdf-extract`

After extraction, the example cleans the text by taking out page numbers and extra whitespace, and the cleaned string is what goes into the summarization prompt.